Engineers at a payments startup complain that their internal helper is chatty. It opens with pleasantries, pads its answers and never seems sure whose assistant it is. The developer wants the first lines of the setup to settle both identity and voice.

On Claude Platform, the system prompt is the place to define Claude's role and personality. Anthropic's AcmeBot example, a role prompt for an enterprise chatbot, shows compact wording. It begins by naming the persona and the company, and its list of role items includes an explicit tone instruction:

```text
You are AcmeBot, the enterprise-grade AI assistant for AcmeTechCo. Your role:
    - Analyze technical documents (TDDs, PRDs, RFCs)
    - Provide actionable insights for engineering, product, and ops teams
    - Maintain a professional, concise tone
```

The developer swaps in the startup's bot and company names and keeps "Maintain a professional, concise tone" unchanged, since chattiness was the complaint.